**The opening checks of the Zoom Phone preflight runbook**

Anthropic's knowledge-work-plugins repository on GitHub includes a partner-built Zoom plugin, a Claude plugin for planning, building and debugging Zoom integrations. Its phone skill contains the Zoom Phone 5-Minute Preflight Runbook, a checklist intended to be run before deep debugging begins. The runbook has seven steps, in this order: product prerequisites, app and OAuth, integration surface, event/data correlation, migration posture, security controls, and a fast decision tree.

The first step concerns the Zoom Phone product. Zoom Phone licenses must be assigned, and admin access to the Phone settings must be available. A third prerequisite is conditional: when the integration requires SMS, the 10DLC/SMS setup must be complete.

The second step turns to the app and its authorization. For user and admin flows, the runbook names a General OAuth app as the app type. The redirect URI and the allow list have to be exact and current, and the required Phone scopes have to be added. The app must also be installed or re-authorized after any change to its scopes.

The third step asks the developer to confirm the integration surface, meaning the way the application connects to Zoom Phone. The runbook covers three of them. With Smart Embed, the iframe or script must be loaded and an approved domain configured. With the API and webhooks, the access token must be valid and the webhook endpoint reachable. With URI launch, the endpoint must use a supported scheme and the client must be signed in.